**First thing to verify per the Zoom plugin's Video SDK Web runbook?**

The integration surface, meaning which Zoom SDK the app is actually built on. Step 1 of the "Video SDK Web 5-Minute Preflight Runbook", shipped in the Zoom plugin for Claude in Anthropic's knowledge-work-plugins repository, is to confirm that the app is a Video SDK custom session flow for Web and not the Meeting SDK. The same step asks the developer to verify that UI and state are driven by session events rather than meeting semantics. Wrapper platforms carry one extra requirement: they need synchronization checks on the bridge between JavaScript and native code, which the runbook calls "JS/native bridge synchronization checks."